**Staged rollout idea: upgrade the main model now and the advisor next sprint?**

*Both roles use Claude Sonnet 5.5 today with the advisor tool, and I like changing one thing at a time.*

That intermediate state won't run. The advisor tool, which is in beta, accepts fewer advisors when the request goes to Claude Sonnet 5.6, and Claude Sonnet 5.5 is no longer among them. A Claude Sonnet 5.6 request that names Claude Sonnet 5.5 as its advisor gets a 400 error. Switch the advisor to a supported model in the same change that upgrades the main model. Claude Sonnet 5.6 itself is a supported advisor, so you can move both roles to it together and keep the same-model arrangement you have now.